**Q: I hate chasing late payments. Some clients are usually prompt and some are late every time, and one template sounds wrong for half of them. Does Claude handle that difference?**

That difference is built into `invoice-chase`, a skill in Claude's Small Business plugin. It ranks your overdue invoices and drafts a reminder for each one, matched to how that customer has paid before. You see the drafts before anything goes out.

The skill's default tools are Airwallex, Gmail, Intuit QuickBooks, Microsoft 365, MYOB, NetSuite, Notion, PayPal, Shopify, Square, Stripe, Xero and Zoho Books. To add the plugin you need a Pro, Max, Ultra, Team, or Enterprise plan.